Jittered backoff is how a Claude app eval runner should handle 429 or overloaded errors: it waits a randomized delay before retrying and caps the number of attempts. The runner also records the retry count with the attempt, so attempts run versus attempts scored can be seen in the data. A zero-delay retry loop, by contrast, multiplies cost invisibly under rate limits.